**Avoiding duplicate accounts on a first Claude sign-in**

A customer who already has an account in your product may one day use Sign in with Claude (beta) for the first time. To keep that person from getting a second account, request the `email` scope and search your accounts for the address in the ID token. Only when the search finds nothing do you create an account, after showing your privacy policy and your terms. All of this is triggered by an unrecognized `sub` claim, which you then store on whichever account results before starting your session.